Iterating a slide-deck agent against an eval happens in rounds in Anthropic's Eval-Driven Agent Development workshop, with a separate numbered agent definition for each round. Those round definitions carry the numbers 01 through 04. Number 00 belongs to the baseline agent, the version that the iteration starts from, and its YAML definition is the file `resources/agents/00-naive.agent.yaml`.